Zanele Vega runs a small agency whose projects use many different languages, and she wants to know which kinds of problems a single tool could flag in Claude's output. The SonarQube plugin, published by SonarSource, lists its coverage in five areas: code smells, duplication, complexity, SAST (static application security testing) and secrets detection. That range takes in both maintainability concerns, such as duplicated or overly complex code, and security concerns, such as exposed secrets. SonarSource states that this coverage spans 40+ languages. Zanele compares those five categories with what her clients' code most often gets wrong, then connects the plugin to a SonarQube instance, which it requires, to apply them to the code Claude writes for her team.